**We're picking a web fetch version for a Claude Messages API integration. Which one do we need to skip cached pages, and which one lets us trim results out of the response?**

Match the version to the optional parameter you need. `use_cache`, which lets you bypass cached content, is available on `web_fetch_20260309` and `web_fetch_20260318`. `response_inclusion`, which controls how result blocks appear in the response when a completed `code_execution` call in the same turn consumed them, is on `web_fetch_20260318` only. `web_fetch_20260209` has neither parameter. If you want both, declare `web_fetch_20260318` in `tools`; for cache bypass alone, `web_fetch_20260309` is enough.

```json
{
  "type": "web_fetch_20260318",
  "name": "web_fetch",
  "use_cache": false,
  "response_inclusion": "excluded"
}
```

Reserve `"use_cache": false` for explicit user requests for fresh content or for rapidly changing sources.